**From number-crunchers to strategic advisors**

Turning accountants from number-crunchers into strategic advisors, with their attention on business growth and high-impact financial decisions, is the aim of one company that builds accounting software on Claude. Its method is automating routine, repetitive accounting work. The company is Campfire, and Anthropic's case study quotes its CEO and Founder, John Glasgow, describing the ultimate goal as being "to elevate the accounting profession."